# Design note: Artifact tool permissions in Claude Code 2.1.268

The Artifact tool in Claude Code reads, updates and publishes artifacts. Version 2.1.268 (September 10, 2026) changed how it was governed in three places: which rules applied to it, which files it would open, and what its prompts showed.

**Rules.** Before this release, a plain `WebFetch` deny or ask rule also covered Artifact tool reads and updates. Version 2.1.268 ended that. Blocking or gating those actions required one of two rules instead:

```text
Artifact
WebFetch(domain:claude.ai)
```

Anyone whose only protection was a bare `WebFetch` rule no longer had artifact reads and updates covered after upgrading.

**Files.** Local Cowork sessions can be set to skip all approvals. In such a session the Artifact tool previously read a local file without asking even when the file lay outside the session's folders or was reached through a symlink. From 2.1.268 it refused both kinds of file. The change was described for local Cowork sessions in that skip-all-approvals mode.

**Prompts.** In the terminal, the permission prompt for editing an artifact's data became a card. The card stated the document count and who could open the artifact, giving the person two concrete details before approving. In the VS Code extension, some artifact permission prompts stopped offering the "don't ask again" choice, which brought them in line with the terminal. The omission applied to some of those prompts, not all.